Forty thousand customer reviews sit untagged in a camping-gear shop's database. A script loops over them, calling Claude once per review to label the topic, and the projected bill looks high for work that nobody is waiting on.

The Message Batches API, part of the Claude API, is built for this case. It processes large volumes of Messages requests asynchronously, and requests sent this way get a 50 percent cost reduction. The endpoint is:

```http
POST /v1/messages/batches
```

Instead of calling `POST /v1/messages` review by review, the script submits its tagging requests to the batch endpoint. The trade is timing: processing is asynchronous, so answers do not arrive as an immediate reply to each request. That suits the review backlog, while the shop's live chat, where a customer waits on screen, stays on the Messages API.